**Getting auto mode on Bedrock, Vertex and Foundry**

Claude Code users running Opus 4.7 or Opus 4.8 through Bedrock, Vertex or Foundry gained access to auto mode in version 2.1.158. The feature arrived on those providers as an opt-in, so a user had to request it rather than receiving it by default. The changelog's instruction for doing so was to set `CLAUDE_CODE_ENABLE_AUTO_MODE=1`.